**Automatic second tries for refusals on Foundry, Google Cloud, AWS and the Claude API**

Teams on Microsoft Foundry, Claude Models on Google Cloud (Google managed or Anthropic managed), Claude Platform on AWS, Amazon Bedrock and its bedrock-runtime variant, or the Claude API can have the SDK pass a refused request to backup models. The trigger is `stop_reason: "refusal"`. Covered models are claude-opus-5, claude-opus-5-5, claude-opus-5-6, claude-sonnet-5-5, claude-sonnet-5-6, claude-haiku-5-5, claude-mythos-5, claude-mythos-5-1, claude-mythos-5-2, claude-fable-5, claude-fable-5-1 and claude-fable-5-2. The feature doing this is the client-side refusal fallback middleware, in beta everywhere listed.